Two conditions decide whether a rate limit group is listed in the full view of a Claude workspace: the group must apply to the workspace, and the organization must have a value for it. Having an override is not a condition, so a `batch` group with `models: null` and an inherited `enqueued_batch_requests` limit qualifies. For a model group, applying means that at least one of its models is accessible to the workspace. This view comes from adding `include_inherited=true` to the workspace list endpoint of the Rate Limits API (Admin API).